`http://127.0.0.1:8400/` is where a browser on the same machine finds the console of a self-hosted Claude Managed Agents Docker Compose stack. With the mock sign-in provider running, click **Continue with SSO** and pick **alice**, the demo administrator. Select **Sessions** in the sidebar, and then select the session that you want to watch. Since the mock provider gives an administrator's token to anyone who reaches it, keep this setup to throwaway data.